Sorting the rounds of an eval hill-climbing run and then inspecting a round's diff with one click requires no separate tooling when the full report viewer is available. The viewer presents the same status table that the `/claude-api hillclimb` loop keeps for each round, in sortable form and next to a diff drawer. The place to find it is the Summary tab at `report.html#tab=summary`.